An operator who no longer has the digest of the chart behind a Claude Enterprise MCP tunnel Helm install has two options. Moving to a newer version is one of them, done by upgrading to a new release. Staying with the version already installed is the other: identify that version and look up its chart digest with the MCP tunnel releases.